Each Delete project status maps to a next step when the Compliance API (Claude Enterprise only) targets a project in claude.ai's new projects experience (`is_coordinated: true`):

| Result | Meaning |
| --- | --- |
| 200 | The project is gone. |
| 403 | Organization settings refused the delete. |
| 409 | Sessions block the delete. |
| Timeout, 429 or 5xx | Handle as a partial delete and apply retry rules. |

After a last call that did not return 200, Get project details is the check for whether the project still exists.